**Code review briefing: raw video handling with the Zoom Video SDK on Linux**

This checklist compares an implementation with the examples in the Zoom plugin's Linux Video SDK guide.

**Frame access.** In the callback `onRawDataFrameReceived`, the `YUVRawDataI420` object describes one YUV420 frame. Its size should come from `GetStreamWidth()` and `GetStreamHeight()`, and its three planes from `GetYBuffer()`, `GetUBuffer()` and `GetVBuffer()`. The frame then goes through RGB conversion before Qt, GTK, SDL or OpenGL draws it.

**Indexing.** Luminance is read at `y * width + x`. U and V share one index, `(y / 2) * (width / 2) + (x / 2)`. Output is written at three times the Y index, and values read from the `char` buffers are cast to `unsigned char`.

**Coefficients.** The ITU-R BT.601 arithmetic should match the guide:

```cpp
int C = Y - 16;
int D = U - 128;
int E = V - 128;

int R = (298 * C + 409 * E + 128) >> 8;
int G = (298 * C - 100 * D - 208 * E + 128) >> 8;
int B = (298 * C + 516 * D + 128) >> 8;
```

Each channel must be clamped afterwards, as in `R = std::max(0, std::min(255, R));`, and likewise for G and B.

**Outgoing video.** Where the app acts as a virtual camera, the guide's `onStartSend` repeatedly calls `sender_->sendVideoFrame(yBuffer, uBuffer, vBuffer, width, height, 0, rotation)`, with a 33-millisecond sleep between frames to reach roughly 30 FPS. Check the two cleanup callbacks as well: the example's `onStopSend` turns the loop flag `sending_` false, and its `onUninitialized` resets the sender pointer to `nullptr`.